A launch coordinator notices that the feature page was written months ago, before engineering cut part of the scope. She wants a review that catches lines the product no longer lives up to, not just risky wording.

The marketing-claims-review skill in the product-legal plugin of Anthropic's claude-for-legal repository runs in four steps. First it extracts every sentence or phrase that asserts a fact, makes a comparison or promises something, leaving pure puffery off the list. Second, it classifies and checks each claim. Third, it checks the copy against the product by looking at the PRD (product requirements document) or asking the PM (product manager). Fourth, it produces the output. The third step addresses her worry: the skill names a common drift in which copy is written from an early spec, the product changes, and nobody updates the copy.